The mockup for a session detail screen at an agricultural co-op has five panels: Claude's reasoning, attached originals, tokens used, cost and response time. The developer intends to fill them from Cowork and Claude Code transcripts fetched through the Compliance API on Claude Enterprise.

None of the five is in a transcript. Local transcripts (sessions on users' machines) and remote transcripts (sessions in the cloud) both exclude thinking blocks, token usage, cost and latency, and raw file bytes are never returned. What they carry is user prompts, assistant text output, and tool calls with their results.

Two panels can be kept by adding a second data feed: token usage and cost are available through the Claude Enterprise Analytics API. The reasoning, original-file and response-time panels can't be filled from session transcripts, so the screen is better built around the prompts, replies and tool activity.